To combine two PDFs into one from the shell, without writing Python, a single command is enough. The one below reads file1.pdf and file2.pdf and produces merged.pdf.

```bash
qpdf --empty --pages file1.pdf file2.pdf -- merged.pdf
```

The program doing the work is qpdf. Anthropic's pdf skill in the anthropics/skills repository picks it as the best tool for command-line merging in its Quick Reference table, where the command appears abbreviated as `qpdf --empty --pages ...`.